Hikers using a trail-advice app dislike staring at a blank panel, so the answer has to flow in as Claude writes it. The app's history screen, though, needs the whole reply saved with its usage. The developer wants both from a single request.

`MessageContentAggregator` in the Claude API C# SDK fits this case. It is an object that gathers stream events while the `await foreach` loop reads them. The developer creates one and passes it to `.CollectAsync(aggregator)` on the stream; the loop shows text live, and the complete `Message` is ready afterwards. With `parameters` as the `MessageCreateParams` request:

```csharp
var aggregator = new MessageContentAggregator();
await foreach (RawMessageStreamEvent streamEvent in client.Messages.CreateStreaming(parameters).CollectAsync(aggregator))
{
    if (streamEvent.TryPickContentBlockDelta(out var delta) &&
        delta.Delta.TryPickText(out var text))
    {
        Console.Write(text.Text);
    }
}
Message message = aggregator.Message();
```

A second pass would send a new request, so the stream is read only once. Streams from `client.Beta.Messages` use `BetaMessageContentAggregator` instead.